Most evenings, after her bakery closes, Priya sits down with accounting, payments, contracts and marketing software and works through the paperwork. She wants help that fits the programs she already pays for, not a new system to migrate into.

Anthropic built Claude for Small Business for this kind of situation. It is a plugin for Claude Cowork, built alongside QuickBooks, PayPal, HubSpot, Canva, DocuSign and other popular small business tools. The plugin connects Claude to the tools an owner already uses and does the back-office work that, as Lina Ochman put it, eats up owners' evenings. Ochman, Anthropic's Head of U.S. SMB, wrote in her September 10, 2026 article "What 1,000 small business owners taught us about AI" that Anthropic launched the plugin in May.